Yuki added one environment variable to her TypeScript agent so that it would report its checklist. Afterwards, the variables set in her shell no longer reached the agent's process. A colleague made the same change in Python and had no trouble.

The two Claude Agent SDK languages treat the `env` option differently. In TypeScript, `env` replaces the subprocess environment, so passing only `CLAUDE_CODE_ENABLE_TODO_TOOLS` drops whatever would have been inherited. Spreading `process.env` first keeps those variables:

```typescript
env: { ...process.env, CLAUDE_CODE_ENABLE_TODO_TOOLS: "1" }
```

In Python, `env` is merged on top of the inherited environment, so the single variable is enough:

```python
env={"CLAUDE_CODE_ENABLE_TODO_TOOLS": "1"}
```

This variable opts a session in to the task-tracking tools, such as `TaskCreate` and `TaskUpdate`, on models that lack them by default. From Claude Code v2.1.268, those are all models except Claude Opus 4.7, Claude Sonnet 4.6, Claude Haiku 4.5 and earlier ones.